A staffing group bought a small recruiting-software company in November and linked its Claude organization under the group's own. Now the group-wide spend for October, a month before the deal, looks higher than it did.

This is how parent-level reports from the beta Usage and Cost Analytics API (`/v1/organizations/analytics/usage` and `/v1/organizations/analytics/cost`) are scoped. Membership is evaluated when the request is made, not during the period reported. A current child organization contributes its history, even from before it joined. An organization that has left contributes nothing, including for months when it was a member.

To see the acquisition's share, the developer adds `group_by[]=organization_id` using the parent's `read:analytics` key.

One more exclusion is silent: child organizations that have HIPAA readiness enabled are omitted, and the response gives no indication of it. Comparing the returned organization IDs with the known list of children helps spot such gaps.